**Several rounds of questions about one spreadsheet**

A budgeting app lets small shop owners ask questions about their sales spreadsheets. The developer currently pastes rows into the prompt as text and starts from scratch with every follow-up question. She would rather hand over the file itself and have Claude run code against it across several requests.

Claude's code execution tool on Claude Platform supports two things that match this goal. File upload lets her supply the spreadsheet as a file, replacing the pasted rows. Container reuse lets a later request use the same container, meaning the environment where the code runs, so each follow-up does not need a fresh one.

The code execution page explains setup, file upload, container reuse and response handling. She can read it at `https://platform.claude.com/docs/en/agents-and-tools/tool-use/code-execution-tool.md`.